**Expanding value sets with Expression Constraint Language**

To expand a value set in the SNOMED CT clinical terminology from within Claude, the language to use is Expression Constraint Language (ECL). Claude reaches SNOMED CT for this through SNOMED International's terminology server. Support for ECL value set expansion comes from a connector on the Claude marketplace, built by SNOMED International and named SNOMED CT Terminology.